**I manage Claude for two companies, one on Team and one on Enterprise. I assumed "Install as app" for artifacts starts switched on in both. Right?**

Only on Team. Install as app is the beta feature that installs a Claude artifact as a desktop app, and its defaults differ by plan.

On Team plans, it is on by default. The highest permission tier, full access to the computer, is the exception: it stays off until an admin enables it. Full access lets an app run programs and read, change, or delete files without asking each time.

On Enterprise plans, the entire feature is off until an owner turns it on in Organization settings > Artifacts. Until then, members can't install artifacts as apps at all.